`@zoom/rtms`, the official SDK for receiving RTMS media from Zoom meetings, webinars and Video SDK sessions, requires Node.js 20.3.0 or later. The RTMS SDK quickstart in the partner-built Zoom plugin (anthropics/knowledge-work-plugins) lists a segmentation fault among the SDK's common issues, and the solution it gives is to upgrade to Node.js 20.3.0 or newer, with Node.js 24 LTS recommended.

```bash
# Requires Node.js 20.3.0+ (24 LTS recommended)
npm install @zoom/rtms express
```